The brand-voice-localization skill, one of 12 in the Brand Tone Skills - Automations.app plugin on the Claude marketplace, adapts supplied brand copy for another language or market. According to the plugin's listing, it does so while preserving the brand voice, factual meaning, terminology and cultural suitability of the copy. Translation review and localization are among its uses.